# Design note: a backdrop SVG for a Claude Code mod in the Desktop app

A Claude Code mod can supply a backdrop as an `Svg` element whose `source` holds the markup. Any one `Svg`'s `source` is limited to 131,072 characters. The backdrop's `scene` name takes letters, digits, `_`, and `-`, up to 64 characters, the same rule that governs command, tool, subagent type, and pane names and the `id` of a placed row.

In the Desktop app, a backdrop `Svg` isn't drawn once its markup passes any of these structural limits:

| Measure | Maximum |
| :- | :- |
| Levels of nested tags, root `<svg>` included | 128 |
| Filter elements named `fe…`, such as `<feOffset>` or `<feMergeNode>` | 512 |
| `<pattern>`, `<mask>`, `<clipPath>`, and `<marker>` combined | 256 |
| Deepest level times link count | 4,096 |

The link count adds up `<use>`, `<pattern>`, `<mask>`, `<clipPath>`, and `<marker>` elements, then caps the total at the number of `id` attributes. Consider markup 40 levels deep, counting the root, with 120 such elements. With 150 `id` attributes the count stays 120, and 40 × 120 = 4,800 is too high. With 90 `id` attributes the count drops to 90, and 3,600 passes.

Put quotes around every attribute value. Without them, tags that aren't nested can be counted as levels.

```xml
<svg viewBox="0 0 10 10"><rect width="10" height="10"/></svg>
```

Other visual elements have separate per-element caps. A `Raster` stops at 512 columns and 256 rows, an `Image` at 255 columns and 255 rows, and a `Shader`'s `values` at eight numbers.